Ten minutes before a committee meeting, a managing partner opens a large workbook on an acquisition target. He has time for one page and needs the business, the case for it and the headline numbers.

Workbooks built with the datapack-builder skill, part of the Investment Banking plugin in Anthropic's financial-services GitHub repository, open with that page. Tab 1, the Executive Summary, is a one-page overview for busy executives. The skill tells Claude to include a company overview of 2-3 sentences on the business model and 3-5 bullet points of key investment highlights. It also calls for a financial snapshot table showing Revenue, EBITDA (earnings before interest, taxes, depreciation and amortization) and Growth for the last 3 years plus projections. A transaction overview is added if applicable, and key metrics are prominently displayed. The format is clean, with bold headers, minimal decoration and critical numbers emphasized.